# Design note: a conversation store that replays thinking blocks

**Problem.** A support assistant on the Claude API saves each conversation and resends it on the next turn. Saved assistant turns include thinking blocks, the content blocks that carry the model's reasoning. The store has to know where those blocks remain valid.

**Record the model and the conversation.** On Claude Opus 5.5 and Claude Sonnet 5.5, thinking blocks are tied to the model and the conversation that produced them. On Claude Opus 5.6 and Claude Sonnet 5.6, they do not carry to earlier models, so a fallback from Opus 5.6 to Opus 5.5 cannot reuse them.

**Record the account.** Blocks from Claude Opus 5.6 and Claude Sonnet 5.6 work only in the account that produced them or in one linked to it. A conversation exported to an unlinked test account loses their use.

**Make history append-only.** The history-editing check concerns requests whose earlier turns were changed, which invalidates replayed thinking blocks. Claude Opus 5.6 and Claude Sonnet 5.6 enforce it for every account, so the store appends corrections as new turns.

**Routing constraints beyond the store.**
- Claude Opus 5.5 returns a 400 for forced `tool_choice`, needs `computer_toolset_20260801` for computer use, and cannot disable thinking. Effort, defaulting to `medium`, is its only thinking control.
- Claude Sonnet 5.5 also returns a 400 for forced `tool_choice`. It needs `computer_toolset_20260801` on the Claude API and Google Cloud, and its advisor tool rejects Claude Opus 4.8, Claude Opus 4.7 and Claude Sonnet 5 as advisors.
- Claude Opus 5.6 requires 30-day data retention unless Anthropic has authorized the organization to use it with zero data retention. Claude Sonnet 5.6 carries no such requirement.